**`x-availableInVersion` in the Claude Desktop bootstrap schemas**

`x-availableInVersion` is an annotation on each configuration key in both Claude Desktop bootstrap schemas, v1 and v2. It names the first Claude Desktop release that reads the key. A bootstrap server, the endpoint an organization hosts to return per-user configuration, can compare it with the caller's release, since the app puts `Claude/<version>` in the `User-Agent` header of the bootstrap request. The server can then vary its response by client version if it needs to.